`enabledPlugins` in Claude Code's managed settings is where an administrator adds a bundle plugin to deploy it to everyone in an organization. A bundle plugin is a plugin whose manifest contains a `name` and a `dependencies` array listing a curated set of other plugins, such as a `backend-standard` bundle that a platform team publishes in an internal marketplace.